Before inference starts on a governed request in a Claude Enterprise organization, the organization's AI security server (the HTTPS service that returns allow or deny verdicts) is called once about that request. The Inference hooks event responsible is named `prompt`. It requires **Check prompts and tool calls** to be on, and on is the default state of that setting. Two other events complete the set of three: `tool_call`, and `file` for the beta file checks.